**The Primary Owner limit in Claude for Government**

**Primary Owner** is the Claude for Government organization role that can do everything an Owner can (manage users, seats and settings in the organization admin portal) and can also grant or remove the Primary Owner role and change a Primary Owner's seat tier. An organization may have up to three active Primary Owners.